`"interrupted"` is a value of `span.outcome_evaluation_end.result` in Claude Managed Agents. It appears when a `user.interrupt` event reaches a session that has an active outcome, which is the rubric-graded iterate loop started with `user.define_outcome`. The value is not set if the session is paused at its budget (`stop_reason: budget_reached`). In that state the interrupt is accepted and ignored, so it does not mark the outcome's evaluation.